# Decision guide: which object type does a prospecting request need?

The prospect skill in the Common Room plugin, a partner-built plugin in the GitHub repository anthropics/knowledge-work-plugins, works with two object types. `Organization` records are accounts already in the Common Room workspace, and `ProspectorCompany` records are net-new companies. The skill's Common Room Prospector usage guide gives Claude sample requests for choosing between them. It presents each match as the likely object type for that wording.

**Is the user asking about existing accounts?** The likely type is `Organization`. The guide gives two examples:

- "Which of my accounts are showing buying signals?"
- "Show accounts that haven't engaged in 90 days"

**Is the user asking for new companies?** The likely type is `ProspectorCompany`. The guide again gives two examples:

- "Find fintech companies in London I haven't talked to"
- "Find new companies matching our ICP"

ICP stands for ideal customer profile.

**Could the request apply to both?** In that case the guide has Claude put a question to the user: "Are you looking for net-new companies, or filtering accounts already in your workspace?" The answer settles which object type to query.

**Can both types be returned together to cover an unclear request?** They cannot share a list. Conflating object types is one of the common pitfalls the guide names, and its instruction is never to mix `ProspectorCompany` and `Organization` results in the same list. When the wording leaves the choice open, the prescribed step is the clarifying question.